A freelance consultant has Claude create quarterly PDF summaries for a client and plans to keep only the file IDs in a notebook, fetching each document whenever the client asks. She also wonders whether downloading needs a separate credential.

The Claude Skills Cookbook answers both points. Files that Skills generate are stored temporarily on Anthropic's servers, so a list of IDs is not a lasting archive. The cookbook says downloaded files should be saved to the local `outputs/` directory, the folder its project structure sets aside for generated files:

```python
file_content = client.files.download(file_id=file_id)
with open("outputs/budget.xlsx", "wb") as f:
    f.write(file_content.read())
```

As for credentials, the Files API, which performs the download, uses the same API key as the Messages API. The key she already passes to `Anthropic(api_key="your-api-key")` serves for both.